An engineer named Hugo, who automates floor-plan rendering for an architecture studio, hard-codes the assumption that every background job from his MCP server starts out as in progress. He also makes up his own reference numbers to track them.

Both habits conflict with the MCP Tasks Extension. SEP-2663, created 2026-04-27 and now Final (a historical record, with the current MCP specification authoritative), lets a server answer `tools/call` with a `CreateTaskResult`. The task inside it is the seed state, typically `status: "working"` but not necessarily, so Hugo's client should read the actual status.

The server-generated `taskId` in that result is what the client uses for every later `tasks/get`, `tasks/update` and `tasks/cancel` call. A poll looks like this:

```json
{
  "jsonrpc": "2.0",
  "id": 2,
  "method": "tasks/get",
  "params": { "taskId": "786512e2-9e0d-44bd-8f29-789f320fe840" }
}
```